Once a long video has been clipped, a user may want to look through the clips, read a transcript, or change an edit. Tools for that stage include the following six:

```
opusclip_list_clips
opusclip_describe_clip
opusclip_get_transcript
opusclip_get_editing_script
opusclip_apply_editing_script
opusclip_create_censor_job
```

All six come from the tool list of OpusClip, a plugin listed in the Claude marketplace.